Someone types "What is quantum computing?" into a chat app built on the Claude API, and for a while there is no feedback that work is under way. The app's server has passed the question to Claude, but it returns nothing to the client until the entire answer has arrived. That pattern of sending, waiting for the full reply and only then responding is a standard non-streaming setup, and response streaming is the solution to its delay.